**`order` on Get chat messages**

`order` is an optional query parameter that sets the sort direction of messages within a response from the Claude Compliance API's Get chat messages endpoint. It accepts two values. `asc`, the default, returns the oldest messages first, and `desc` returns the newest messages first.

```
GET /v1/compliance/apps/chats/claude_chat_abc123/messages?order=desc
```